`type`, `source`, `title`, `content` and `citations` make up a `search_result` block in the Claude Messages API, and the layout stays the same in a user message and in a `tool_result`:

```json
{
  "type": "search_result",
  "source": "https://docs.company.com/guide",
  "title": "User Guide",
  "content": [{ "type": "text", "text": "Important documentation..." }],
  "citations": { "enabled": true }
}
```

`content` is an array of text blocks. The `citations` setting has to agree across the request: pre-fetched and tool-returned results are either all enabled or all disabled, and a mixture results in an error. Citations are disabled by default.